**Where do images in a project turn up?**

*Designers on our Claude Enterprise plan drop screenshots and other images into projects. I went looking for an image attachment type in the Compliance API and found none. How are they represented?*

Images share a type with other uploads. List project attachments reports an uploaded image, PDF, or spreadsheet as an entry whose `type` is `project_file`. The only other attachment type is `project_doc`, which is for plain-text documents. Expect the ID of a `project_file` to begin with `claude_file_`, or with `claude_proj_file_` if the project is in the new projects experience, the kind where Claude coordinates work in one ongoing conversation. With either prefix, the content comes from the Download file content endpoint.